Kenji is building a museum guide bot that should appear in a session with prerecorded narration and rendered images instead of a real microphone and camera. His question is where to plug those in, and when.

With the Zoom Video SDK for Linux, custom media is injected through virtual devices, which are classes he implements and attaches to the session context. The Zoom plugin's SDK architecture guide in anthropics/knowledge-work-plugins says both must be set before joining:

```cpp
session_context.virtualAudioMic = new VirtualMic();
session_context.audioOption.connect = true;
session_context.audioOption.mute = false;

session_context.externalVideoSource = new VirtualVideo();

video_sdk_obj->joinSession(session_context);
```

`VirtualMic` implements `IZoomVideoSDKVirtualAudioMic` and carries the narration, with audio connected and unmuted. `VirtualVideo` implements `IZoomVideoSDKVideoSource` and carries the images. Kenji places every assignment above the `joinSession(session_context)` call.